# What You Get When You Say Nothing: Defaults Set in August 2026

Code depends on defaults whenever it omits a setting. Several Claude Platform releases from August 19 and 20, 2026, set or changed what an omission means.

**On by default.** When the computer use tool left beta on the Claude API as `computer_toolset_20260801` on August 19, `zoom` came enabled, and no beta header was needed.

**Off until requested.** The browser use tool (`browser_toolset_20260801`), launched the same day, drives a browser that the developer's application hosts. It offered element references, form input, tab management, and download reporting, while file upload was opt-in.

**An omitted header.** From August 19, Files API requests sent without `files-api-2025-04-14` used the current response format. That format has `page` and `next_page` pagination, an `ids[]` filter for listing, and file expiration, where an upload sets `expires_in_seconds` and the file object reports `expires_at`. `/v1/files` requests that sent the header got the previous format.

**An omitted field.** In Claude Managed Agents, an entry in the `agent_toolset_20260401` `configs` array is identified by `name`, and `type` is optional. Requests with only `name`, `enabled`, and `permission_policy` kept working after the August 19 update.

**A default that was removed.** In version 1.0 of the Anthropic Python SDK (August 20), `AnthropicBedrock`, the client for Amazon Bedrock, began raising an error when no AWS region is configured. Earlier versions fell back to `us-east-1`.

**A keyword that became necessary.** The same SDK version changed `.with_raw_response` on the async client, whose results began to need `await response.parse()`.